Aiko's cluster has a control plane on a public address, and she does not want code written by an agent to be able to call it. Blocking private ranges does nothing for a public address.

In the `cma-sandboxes` Helm chart for self-hosted Claude Managed Agents sandboxes, `egress.clusterCIDRs` closes that gap. Under the default `egress.mode: publicInternet`, its entries join the internet policy's `except` list. Before the first session runs, she adds the cluster's API endpoint as a `/32`, plus any pod, service or node range of hers outside the blocked ranges (10/8, 172.16/12, 192.168/16, 100.64/10 and link-local):

```yaml
egress:
  clusterCIDRs:
    - 203.0.113.10/32        # the cluster's API endpoint
```

Sandbox nodes must not carry public addresses, so she uses a private cluster or private node pool; otherwise their range goes in the list too. `egress.clusterIsPrivate: true` replaces the list only when all of these already sit inside the blocked ranges.